**Zoom is opt-in for the computer toolset, right? Where do I switch it on?**

It's already on. In the Claude Messages API computer toolset (`computer_toolset_20260801`), which declares the computer tool family in one `tools` entry, every member is enabled by default, and `zoom` is no exception. An entry with only the `type` field therefore offers zoom to the model.

The control for it is `configs.zoom.enabled`, inside the object that holds per-member overrides. To take zoom away, set that to false:

```json
{
  "type": "computer_toolset_20260801",
  "configs": {"zoom": {"enabled": false}}
}
```

A member disabled this way is removed from the schema served to the model, while the other members stay at their defaults.